The sales director emails product counsel on a Monday: the team wants software to rank incoming leads automatically, and he asks whether that is allowed and what strings are attached.

Counsel can run the request through use case triage in Anthropic's `ai-governance-legal` plugin, from the claude-for-legal repository:

```
/ai-governance-legal:use-case-triage "Sales team wants to use AI to score leads automatically"
```

The command classifies the use case against the team's registry as approved, conditional or never, and it flags missing assessments. Its output gives the risk tier, a registry match or gap, the required conditions, and whether an impact assessment is needed. The README cautions that triage is only as good as the registry. The output is a draft, so counsel reviews it before answering the director.